**Grouping by `api_key_id` in Get Cost By Dimension**

`api_key_id` is a `group_by[]` dimension of the Claude API's beta endpoint `GET /v1/organizations/analytics/cost`. It reports the tagged ID of the API key that authenticated the requests, no matter which identity the `actor` dimension resolves to. Usage that no API key authenticated has a null value, and the field is populated only when requested.

```http
GET /v1/organizations/analytics/cost?starting_at=2026-09-01T00:00:00Z&group_by[]=api_key_id
anthropic-beta: analytics-usage-cost-2026-08-24
```